**`command` and `args`: configuring a stdio MCP server in TypeScript**

In the TypeScript Claude Agent SDK, `command` and `args` define a stdio MCP (Model Context Protocol) server, which is a local process speaking over stdin/stdout. `command` names the program and `args` lists its arguments. The entry sits under `mcpServers`, and `allowedTools` permits the tools Claude may call:

```typescript
const options = {
  mcpServers: {
    filesystem: {
      command: "npx",
      args: ["-y", "@modelcontextprotocol/server-filesystem", "/Users/me/projects"]
    }
  },
  allowedTools: ["mcp__filesystem__read_file", "mcp__filesystem__list_directory"]
};
```

Swap `/Users/me/projects` for a directory on your machine. The Python SDK takes identical `"command"` and `"args"` keys inside `ClaudeAgentOptions(mcp_servers={...}, allowed_tools=[...])`.